With default settings, a Google Cloud project using Claude Models on Google Cloud (Anthropic managed) gets audit entries for encryption key routes but not for messages requests. The reason is that Cloud Audit Logs assigns each API route to one of two types. Encryption key routes and certain other organization-level routes fall under the always-on type, Admin Activity logs. Most routes, including those for messages, batches, files, skills, models, and Claude Managed Agents resources like credential vaults, fall under Data Access logs, which start out disabled.